One API key for hundreds of models, Fable, Opus, and Sonnet among them, is an offer made in Vercel's listing on the Claude Marketplace. The listing attaches two further claims to it: failover happens automatically, and there are no extra fees. The Vercel primitive that provides this single key is Vercel AI Gateway.